**Language-practice bot on Converse: changing the rules halfway**

*Chatty:* My little Spanish practice bot runs Claude through Bedrock's Converse API, and I love it. After the warm-up I'd like to slip in a new system instruction, something like "switch to past tense drills". Can Converse do that?

**Answer:** Converse takes Claude's system instructions through its top-level `system` parameter, which is where your bot's standing instructions belong. To add system instructions in the middle of a conversation, you need to call the InvokeModel API instead.

Check your model before you port the code. On Amazon Bedrock's `bedrock-runtime` endpoint, mid-conversation system messages through InvokeModel are limited to select models, and Claude Sonnet 5 is not one of them.